Priya maintains an old billing system at an insurer and wants to move just one piece of it to a modern language, with evidence that nothing changed, before committing to the rest. The `modernize-transform` command of the Code Modernization plugin, published in Anthropic's claude-plugins-official GitHub repository, is built for this job. It rewrites one legacy module in a target stack and produces tests that prove the new code behaves the same.

Its arguments are:

```
<system> [module] [target-stack]
```

Only the system is mandatory. The command treats the work as "one vertical slice of the strangler fig", so a single module is replaced per run. The result is written to `modernized/$system/$module/`, where `$system` and `$module` stand for the names passed in. Priya can find the tests and the new implementation under that folder.